**MCP extensions that come with no guarantees**

Some Model Context Protocol (MCP) extensions promise nothing to the people who implement them. Their design might be altered in any way or vanish, and a change can arrive at any moment with no notice. An extension gets this status when it is added by an Extension Maintainer, or when any Maintainer sets up an `experimental-ext-` repository. Of the three MCP lifecycle stages (Experimental, Beta and Stable), this describes the Experimental stage.